Two engineers at a property management firm disagree about their Mac app, which embeds Zoom calls with tenants. One wants the rules for trying a failed join again to sit beside the button code, and the other asks which part should decide a participant's role.

The macOS architecture reference in the Meeting SDK skill of the partner-built Zoom plugin (anthropics/knowledge-work-plugins) settles both points with its reference flow:

```text
macOS App -> Meeting Coordinator -> Backend Signature Service -> Meeting SDK
```

Each stage has one thing attached to it. User actions feed into the macOS app. The meeting coordinator, which is the join/start state machine, holds state and retry policy. The backend signature service holds role/token policy. The Meeting SDK reports through service delegates.

By this flow, the retry rules belong in the coordinator rather than the interface code, and the role decision belongs in the backend signature service.